When a run reports that forty files "passed", the number means only what the agents were told the word means. It could stand for "compiled", for "tests ran clean" or for something looser. In Claude Managed Agents (beta), those instructions come from prompts written by the agent-authored workflow, so that is where to look up how terms like "passed" and "confirmed" are defined. Checking these definitions is one item in reviewing a dynamic workflow.